# How to set up the secrets file for a self-hosted Agent Proxy on a Linux VM

These steps prepare a Linux VM so that the self-hosted Agent Proxy can hold a bearer token itself while claude.ai stores only a reference to it.

**1. Store the token.** Use a root-owned script at mode 755, saved as `/usr/local/sbin/save-agent-proxy-secret`. It insists on a terminal, reads the token silently, writes `Bearer ` plus the token to a temp file in `/etc/agent-proxy/secrets`, gives that file to `agent-proxy:agent-proxy`, and moves it into place. Run `sudo -l` beforehand. If the output lists `log_input`, `log_ttyin`, or `LOG_INPUT`, `sudo` can record what you paste, so sign in as root without `sudo` and run the script directly. Otherwise:

```bash
sudo /usr/local/sbin/save-agent-proxy-secret
```

Paste the token only when the script waits for it, in your own terminal, and look for `Saved`.

**2. Install the secrets file.** `secrets.yaml` lists each value's location and permitted hosts. This command lets the proxy's account read the file but not change it:

```bash
sudo install -m 640 -o root -g agent-proxy secrets.yaml /etc/agent-proxy/secrets.yaml
```

**3. Tell the proxy where the file is.** Run `sudo systemctl edit agent-proxy` to open a drop-in file for the proxy's systemd unit, and add:

```ini
[Service]
Environment=SELF_HOSTED_AGENT_PROXY_SECRETS_FILE=/etc/agent-proxy/secrets.yaml
```

**4. Restart and check at once.**

```bash
sudo systemctl restart agent-proxy
```

Confirm that `/readyz` answers 200. A secrets file that doesn't parse stops the proxy from starting, and a long outage can end running runners. When startup fails, find the `secret config:` line in the proxy's log, correct the file, and restart again.